Work in an async tools client for Claude Managed Agents (beta) is split in two. The main loop reads events and sends messages, while a background function runs the custom tool and reports its result to the session. In this Python branch, `deploy` is that function and `send_message` is a helper that sends a `user.message`:

```python
case "agent.custom_tool_use" if event.name == "deploy":
    threading.Thread(target=deploy, args=(event.id, event.input)).start()
    send_message("While that runs, draft the release note.")
```

No permission outcome is checked, which restricts it to `always_allow` tools. The split comes from the standard `threading.Thread` class.